A parcel-tracking startup lets anyone use its connector without logging in, and it asks business customers to paste a server URL into a field in Claude before connecting. The founders now want newcomers to get accounts during that setup.

Sign-up from a connector, part of the signing in with Claude beta, fits the goal, but two things have to change first. The connector must be a remote connector whose listing has **Authentication requirement** set to **Always required**, so optional login doesn't qualify. It must also connect with no form in Claude beforehand. A field for a server URL is such a form, and so is a region picker.

The startup sets authentication to **Always required** and removes the URL field. These are two of several prerequisites, which also include a published, Verified listing with one server address.